Tomasz owns a driving school and is tired of summaries saying that marketing "went well" or conversions "slipped". He cannot act on statements like that.

The growth-pulse skill in Anthropic's Small Business plugin addresses this in its output template. Every item under "What's working" must be specific and include the number. Every item under "What isn't" must be specific and include both the number and the likely cause.

The template's made-up worked example shows the difference. One working item reads "Referral revenue is up 22% with no spend behind it." One problem item reads "Median first response is 31 hours. Paid-social leads arrive at all hours and sit overnight." The second gives Tomasz a figure and a probable reason together, which is the extra requirement the template places on the problem list.